`between_tools` is the thinking type that turns off up-front thinking on Claude Sonnet 5.5. Up-front thinking is the reasoning the model does before it starts to respond. Anthropic's changelog says to send this setting instead of `disabled`:

```
thinking: {"type": "between_tools"}
```

One condition is attached: the instruction applies at high effort or below, where effort is the level set for the request.